A property management assistant on `claude-sonnet-5-5` rewrites its system prompt mid-chat whenever building rules change. Tenants' chats keep failing with the Claude API 400 error that a thinking block "is bound to a different conversation."

Preserved thinking runs a prefix check, which fails a thinking block when content before it changed after Claude produced it. The long-term fix is an append-only integration, one that adds new content at the end of the conversation. It takes three steps.

1. Find the change. The error can name it.
2. Stop making it, or new conversations can get the error too. New building rules go out as an update at the end of the conversation.
3. Keep sending each running conversation the `system` and `tools` of its last successful request.

Meanwhile, the beta setting `thinking.block_binding.prefix_mismatch_behavior: "drop_block"`, sent with the header `anthropic-beta: thinking-binding-controls-2026-08-01`, keeps affected chats going.